Whenever the rules generated from her forum's posting policy contain an error, Ines throws the whole output away and asks again from scratch. She would rather keep the good rules and correct only the broken ones.

The Claude Cookbook guide "Content policy enforcement with Claude" shows a Python pattern for that, the repair loop in `pipeline.compile_policies`:

```python
for round_no in range(max_repair_rounds + 1):
    doc = _parse_json_reply(claude_reply(messages))
    problems = validate_document(doc, schema, context_schema)
    if not problems:
        return doc, attempts
    messages += [assistant(reply), user("Fix ONLY these problems: " + json.dumps(problems))]
```

Each round parses Claude's reply as a JSON ruleset and checks it statically against the extraction schema and the context schema. A clean document is returned at once. Otherwise Claude's reply and a fix-only user turn listing the problems are appended to the conversation. The loop runs at most `max_repair_rounds + 1` times. This is an excerpt; the full code is in the guide's `pipeline.py`.